**The first response of a PTC run on `claude-sonnet-4-6`**

The first response in the Claude Cookbook's November 24, 2025 Python example of programmatic tool calling (PTC) came from `claude-sonnet-4-6` with `stop_reason` set to `tool_use`. PTC is the Claude API beta (`advanced-tool-use-2025-11-20`) that lets Claude write code that calls tools in the code execution environment. The response held three content blocks:

1. A text block describing the plan.
2. A server tool use block with ID prefix `srvtoolu_` and caller `direct`, containing the Python code that Claude wrote.
3. A tool use block for `get_team_members`, the example's employee lookup tool, with ID prefix `toolu_` and the code execution environment as its caller.